An independent consultant who pays for Claude read about live charts and code-built animations, and wanted to know whether both were open to him. The two features had different plan requirements. As announced on October 8, 2026, Claude Dashboards, which builds dashboards that stay current with connected data, was in beta on paid plans. Claude Motion, which makes animated explainers by writing code, was in beta on Team and Enterprise plans. His plan was paid but was neither Team nor Enterprise, so it matched the condition for Claude Dashboards and not the one for Claude Motion. A client of his on a Team plan met the condition for Claude Motion. On Enterprise plans there was one more step, since both features are off by default until an admin turns them on.